**Q: My Claude Code plugin's name starts with `claude-`, and the validator now calls it reserved. Does that mean nobody can install it?**

People can still install it. Claude Code installs and loads a plugin even when its name draws the reserved-name error, which is the `claude plugin validate` error for names that pass as one of Anthropic's own:

```
Plugin name "<name>" is reserved: it passes as one of Anthropic's own
```

The refusal happens in two authoring commands instead. Both `claude plugin init` and `claude plugin tag` turn down a name that draws this error. So the restriction affects you as the author when you run those commands, while installing and loading keep working. To use `init` or `tag`, you need a name that doesn't trigger the error.